Somebody else already holds the bucket name that a choir sheet-music library wanted. The developer learns this midway through Terraform and considers editing the name and rerunning in place.

For customer-owned storage in Enterprise Frontier Safeguards (beta) on Claude Platform, a taken Google Cloud Storage name calls for a restart. First, delete the storage destination, which is the Claude Console's term for Anthropic's record of the bucket (the Admin API calls it an External Storage). Next, go back to the start of the create-and-test steps with a new name and a new empty folder. The name takes 3 to 63 lowercase letters, digits, and hyphens, starts and ends with a letter or digit, and can't start with `goog` or contain `google`.

The developer should expect leftovers: the key and roles made by the first apply stay in the project.